**The coordinator keeps handing jobs to the wrong specialist. Mine are called "helper-1" and "helper-2". Where do I fix this in Claude Managed Agents?**

Start with the names and descriptions. In a multiagent session (beta), the coordinator chooses whom to spawn from each roster entry's `name` and `description`, and "helper-1" tells it nothing. Write both fields for the coordinator as reader, stating what the agent is good at and what to hand it. With the Python SDK:

```python
test_writer = client.beta.agents.create(
    name="Test writer",
    description="Writes and runs tests. Give it the module path, the behavior to pin down, and the test command; it adds test files, runs them, and reports results with output.",
    model="claude-sonnet-5-6",
    system="Write focused tests for the behavior you are given.",
)
```

Keep each name unique across the roster.